**What does supplement mode add on top of my bar prep course?**

In the study-plan skill of Anthropic's claude-for-legal Law Student plugin, supplement mode keeps your commercial prep course as the primary curriculum. The plan's daily schedule is lighter and fills gaps only: extra MBE drilling on your weak subjects, targeted essay practice, and flashcard loops on the topics you're missing. It doesn't duplicate what the course covers or rebuild the course's calendar.

The skill also adds an entry to `confidence_flags`, the block where the plan notes its assumptions: "Supplement mode — this plan assumes you're on track with [prep course] for primary coverage. If you fall behind on the prep course, tell me and we'll re-plan." So if you slip on the course, say so and the plan can be redone.